**Test-file hook: protecting the feedback loop**

The test-file hook is an automated control that blocks edits to test files during a fix task. Claude Academy's AI-native SDLC playbook uses it to protect Claude's feedback loop, the checks a session runs on its own work. The reasoning is that an agent fixing code must not be able to weaken the check on that code. An alternative to the hook exists: inspect the diff in review and reject any change that touches a test.